**Installing Claude Desktop on 3P when no package mirror is reachable**

`Failed to fetch` is how `sudo apt install ./claude-desktop-offline.deb` ends on an Ubuntu device that can't reach a mirror. The offline package of Claude Desktop on third-party (3P) can then be installed with fewer system packages, but what gets left out has to be added before anyone begins working. The gaps are the packages behind tasks, the sandbox and SSH remote sessions, plus `gnome-keyring`, needed for saving sign-ins and encrypting saved keys on devices without KDE Plasma. The flag is `--no-install-recommends`, run from the folder with the `.deb`:

```bash
sudo apt install --no-install-recommends ./claude-desktop-offline.deb
```